**Progress-update `thinking` blocks**

Progress-update `thinking` blocks carry the short notes that Claude Fable 5.1 writes between tool calls, covering what it just found and what it is doing next. Whether they contain text depends on `thinking.display`. Under the default value, they are empty:

```json
"display": "omitted"
```

So when an agent built on Claude Fable 5.1 seems silent, the first check is whether the client receives these updates at all. If they are not being requested, they might simply not be reaching users.